The owner of a bicycle repair shop is waiting on four post options for the week. Three came out well and one broke. It might seem harmless to show him the three good ones with the broken one alongside.

The gotchas file of the canva-creator skill, part of Anthropic's small-business plugin, warns against that. A design in a batch can fail through a job error, an expired preview URL or a rendered placeholder. If the partial carousel is presented anyway, the owner sees something like this:

```
Week 1 designs are ready:
[Option A — real preview]
[Option B — real preview]
[Option C — real preview]
[Option D — Show Image placeholder]
Which one should I use?
```

The single gray rectangle makes him lose trust in the rest of the carousel, even though the other three designs are fine. The skill instead has Claude present the batch only when all four previews are permanent and verified.